Warehouse staff snap a shelf photo, and a stock-counting tool on the Claude API returns a bin diagram, structured counts and a plain note on discrepancies. The developer has been pasting all four items into a homemade gallery page for review.

The full viewer of the `/claude-api hillclimb` report already covers these types through the `kind` field of each `attachments` entry. It draws `image` and `svg` inline and puts `json` and `text` in a `<pre>` element, each with a Hide/Show toggle.

The photo is an input, so it goes on the case's `results.jsonl` row. The outputs go on the trace turn that produced them:

```json
{"role":"assistant","content":"...","attachments":[{"kind":"svg","ref":"v1/out/bins.svg"},{"kind":"json","ref":"v1/out/counts.json"},{"kind":"text","ref":"v1/out/note.txt"}]}
```

Paths are relative to the flow root. Files over about 2 MB become download links, and the lite report displays none of these.